The lever shortlist for a Claude API workload is a brief set of latency changes, each given with its reason and chosen by where the wait actually sits. A long prompt read again on every call points toward prompt caching, while thinking that makes up most of the output points toward lower effort. Most levers will not earn a place on a given workload. The user's own interest is also reason enough to add a lever or leave one off.